Amazon Bedrock and Claude Platform on AWS are the two AWS routes to agent configurations in Claude Managed Agents, which are reusable, versioned definitions of an agent's model, system prompt and tools. Both routes are in Beta, and on Amazon Bedrock some of the behavior works differently. Google Cloud has its own route, named Claude Models on Google Cloud (Anthropic managed), which is in Beta as well.